**Deleting from the "Projects" page in Claude**

The "Projects" page in Claude (claude.ai/projects) lets you delete a classic project in four steps:

1. Locate the project on the page.
2. Click the three dots ("..." button) in the upper right corner of the project.
3. Select "Delete" from the menu that appears.
4. Click "Yes, delete" in the pop-up to confirm.

The deletion is permanent and covers the project's chats, files, and instructions. An archived project must be unarchived before it can be deleted.